Whenever Aisha is away or buried in a release, conversation about Claude Code on her infrastructure team stops. Every tip and every answer has been coming from her alone.

This is the problem addressed by "grow the circle," the third behavior in the Claude Code champion kit. A champion, the engineer helping a team adopt Claude Code, establishes a small number of lightweight, recurring habits so that momentum continues even when their attention is elsewhere. A dedicated channel and a weekly thread are the kit's two examples. Aisha could set up either one and let teammates post and answer there. The reasoning is that adoption depending on a single person is fragile, whereas adoption carried by shared habits continues to compound on its own. The habits should stay few and light, so the role does not become a second job.